Halfway through submitting his library-catalog server to the Claude Connectors Directory, Kwame sees two of its tools flagged and looks for a box where he can type corrections into the form.

The correction belongs on his server. In the Tools step of the developer portal at claude.ai/directory/manage, the tools, prompts, and resources sync automatically from the connected MCP server. They appear grouped by whether their annotations declare them read-only or write. A flag means that a tool is missing its title or annotations, and flagged tools must be fixed on the server before submitting.

Every tool needs a `title` and the applicable `readOnlyHint` or `destructiveHint` annotation. Kwame adds those to the two tools in his server's code and then continues with the submission.